**Confirmation checks for newly covered cloud features**

The confirmation checks for the unified HIPAA configuration tell a Claude Enterprise organization when it can start using newly covered features with protected health information (PHI). Until every check that applies has passed, PHI must stay out of those features. The check for cloud features, such as Claude Code cloud sessions, cloud scheduled tasks, and Remote Control, has two parts: at least one hour has gone by since the configuration was applied, and an Owner has turned on the specific feature that members plan to use.